Hoping to trim a monthly bill, the developer of a grammar coach for Portuguese learners removes the option that displayed Claude's reasoning. Learners now see only corrections, yet spending does not move.

On the Claude Messages API, thinking is the working-out that Claude does before it answers, and all of it is billed as output tokens. Visibility plays no part in the charge. These two Python settings cost the same:

```python
thinking={"type": "adaptive"}
thinking={"type": "adaptive", "display": "summarized"}
```

The first returns thinking blocks with no text, and the second fills them with a summary. An empty block therefore does not mean free reasoning.

What changes the bill is how much Claude thinks. Effort controls how readily and how deeply it does so, and lowering effort is the step to take when routine requests like short corrections cost too much.